**Q: I want to remove one tag from my agent's `metadata` in Claude Managed Agents. Since `tools` gets replaced wholesale, I figure I resend the map without that key?**

That assumption doesn't carry over, because `metadata` is a patch in the beta Update Agent endpoint (`POST /v1/agents/{agent_id}`). To delete a key, set it to null explicitly. To add or change a key (an upsert), set it to a string. This body deletes `foo` and upserts `team`:

```json
{
  "metadata": {
    "foo": null,
    "team": "research"
  }
}
```

The stored metadata is limited to 16 keys. Each key can be up to 64 characters long, and each value up to 512 characters. Omitting the `metadata` field preserves what is stored.